**Q: I'm nervous about trying Claude in Outlook. Once it writes a reply or sets up a meeting, it just sends it for me, doesn't it?**

No. Claude for Outlook, part of Anthropic's Claude for Microsoft 365, does not send on its own. Drafts and calendar invites both open in Outlook's native compose form, and they wait there for you to click send. What Claude does is the work before that click: it triages your inbox in one prompt, drafts replies, and finds time across calendars. For example, you can ask Claude what needs your attention and get replies drafted for a few quick wins, then send them yourself.